**Four wrong assumptions about OpenTelemetry support for Claude, corrected**

OpenTelemetry is a vendor-neutral standard for tracing. On Claude Platform it records Messages API requests, tool uses, and Managed Agents sessions as traces composed of spans, where a span is one step in a request. These four beliefs lead teams to plan around the wrong constraint.

**"Tracing needs one of the newest models."** Every model supports OpenTelemetry. The thing to verify is the platform, because platforms differ in which APIs they list as traceable.

**"Google Cloud is Google Cloud."** Two offerings carry nearly the same name and have different entries. Claude Models on Google Cloud (Anthropic managed) lists OpenTelemetry for Managed Agents in addition to the Messages API. Claude Models on Google Cloud (Google managed) lists it only for the Messages API. The words in parentheses decide whether Managed Agents tracing is listed.

**"Amazon Bedrock (bedrock-runtime) must cover something that Amazon Bedrock lacks."** The two are named as separate platforms, but for OpenTelemetry they are interchangeable. Each has Messages API tracing available on all models, and neither has a Managed Agents entry.

**"Microsoft Foundry has no OpenTelemetry support, since it is missing from the Managed Agents list."** Only half of that statement holds. Managed Agents is indeed not listed with OpenTelemetry support on Microsoft Foundry. Messages API requests on Microsoft Foundry can be traced, whichever model handles them.